**Path prefixes** is a field in the **Edit connection** dialog of a Google Cloud connection in Claude Tag's federated agent access, where an admin lists the REST paths that Claude needs on each of the connection's hosts. A Google service's Model Context Protocol (MCP) endpoint can share a host with its REST API, so each prefix should include the API version, as in `/bigquery/v2/` or `/storage/v1/`. A shorter prefix such as `/storage/` can cover an MCP endpoint too. Uploads and downloads have their own paths, such as `/upload/storage/v1/`, `/download/storage/v1/`, and `/resumable/upload/bigquery/v2/`.